`text_editor_20250728` has one version name but two overhead figures, depending on the Claude model that uses it. On Claude 4.7 and later models and on Claude Mythos Preview, this text editor tool needs 974 additional input tokens. On Claude 4.6 and earlier models it needs 745. Apart from that overhead, the text editor tool shares the pricing structure of other Claude tools, with input and output tokens billed at the standard rates of the model you choose.